**Separating platform auth from first-party credentials**

Three platform clients in Anthropic's Python SDK inherit from the `Anthropic` class: `AnthropicAWS`, `AnthropicFoundry` and `AnthropicGoogleCloud`. Because they bring authentication of their own, they are not meant to go through the first-party credential chain. The contributor guide CLAUDE.md in `anthropics/anthropic-sdk-python` identifies what keeps these subclasses off that chain as `_is_base_client()`.